`git diff --quiet claude-lock.json && exit 0` ends the lockfile step early when `ant apply`, the `ant` CLI's Claude API resource command, left its lockfile unchanged. Otherwise the step commits, rebases and pushes:

```bash
git diff --quiet claude-lock.json && exit 0
git commit -am "Update claude-lock.json [skip ci]"
git pull --rebase
git push
```

The rebase is there because `main` can move during the apply, and a plain push would then be rejected. These commands only handle a lockfile Git already tracks, so run the first `ant apply` locally and commit the file before enabling the workflow.